**When a security rule must be strictly enforced**

If a rule must never be broken in a Claude Code project, enforce it with a hook that blocks the edit or with a CI check. Advice written for a reviewing model is weaker: a breach is reported for Claude to fix, the write still lands, and some breaches can go unnoticed. Rules placed in `.claude/claude-security-guidance.md`, which the security-guidance plugin's end-of-turn and commit reviews load, are advice of this kind, so use them together with a blocking hook or CI when enforcement matters.